# Worked example: a payment reminder from button to sent mail

This example follows one action through the email-agent demo in Anthropic's `claude-agent-sdk-demos` repository, as laid out in its TypeScript Actions Specification (v2). An action is a one-click chat operation built from a reusable template plus parameters that the agent fills in.

**The template.** `send-payment-reminder-to-acme.ts` has the id `send_payment_reminder_acme` and sends a reminder for an overdue invoice. The recipient, accounts.payable@acmecorp.com, is hard-coded in the handler. Its `parameterSchema` requires the strings `invoiceNumber`, `amount` and `dueDate`, and the number `daysPastDue`.

**The instance.** In the conceptual example, the agent supplies all four values and the button's metadata:

```typescript
{
  instanceId: "act_abc123",
  templateId: "send_payment_reminder_acme",
  label: "Send payment reminder to ACME Corp for Invoice #2024-001",
  description: "Invoice #2024-001 ($5,000) is 15 days past due",
  params: {
    invoiceNumber: "INV-2024-001",
    amount: "$5,000",
    dueDate: "December 15, 2024",
    daysPastDue: 15
  },
  style: "primary",
  sessionId: "session_xyz",
  createdAt: "2025-01-06T10:30:00Z"
}
```

**The click.** The frontend's request to the server identifies the action by instance ID and session ID:

```typescript
{ type: "execute_action", instanceId: "act_abc123", sessionId: "session_xyz" }
```

**The handler.** The `context` argument gives the handler its email and notification methods. After composing `body` from the four parameters, and with `acmeEmail` holding the fixed address, it sends the mail, raises a success notification and reports the ID of the sent message:

```typescript
const result = await context.sendEmail({
  to: acmeEmail,
  subject: `Payment Reminder: Invoice ${invoiceNumber} - ${daysPastDue} Days Past Due`,
  body
});

context.notify(`Payment reminder sent to ACME Corp for ${invoiceNumber}`, {
  type: "success",
  priority: "normal"
});

return {
  success: true,
  message: `Payment reminder sent to ACME Corp for ${invoiceNumber}`,
  data: { messageId: result.messageId, invoiceNumber }
};
```

For this instance the subject line reads "Payment Reminder: Invoice INV-2024-001 - 15 Days Past Due".